A developer at a travel agency kicks off an itinerary-building agent from a script and sends a colleague to look at it in the browser. The colleague finds nothing there.

The likely cause on a self-hosted Claude Managed Agents server is the key. When a session is started with the server API key, only administrators see it in the console on that server. An administrator opens the console in a browser, selects **Sessions**, and picks the session.

The developer can also follow it from the terminal where `ANTHROPIC_BASE_URL` and `ANTHROPIC_API_KEY` point at the server, by passing the session ID to the `ant` CLI:

```bash
ant beta:sessions connect sesn_011CZkZAtmR3yMPDzynEDxu7
```

The ID above is an example to replace. Either view displays the session's status, which tells him whether the agent is idle.